`computer_toolset_20260801` is not a drop-in replacement for the beta versions of Anthropic's computer use tool. Anthropic's changelog warned that upgrading to it changes the request shape and tool handling. When the tool became generally available under this toolset version, Anthropic also said that the earlier beta versions remained available for existing integrations.